# Defaults and limits worth memorizing for self-hosted Claude Managed Agents

Some behavior of a Kubernetes install comes preset, and some you must configure yourself. A sandbox here is the pod in which a session's tools run.

## What you get without asking

- **Network mode.** `egress.mode` in `cma-values.yaml` defaults to `closed`. Sandboxes see your servers and the dispatcher that assigns their pods, but no DNS server. Expect `pip install` and `curl` to a website to fail; the mode suits commands that need no network.
- **Blocked ranges.** When sandboxes have public internet access, the chart already blocks `10.0.0.0/8`, `172.16.0.0/12`, `192.168.0.0/16` and `100.64.0.0/10`.
- **Image pulls.** Sandboxes can't start during a registry outage.
- **Pod lifetime.** A sandbox pod disappears about 5 minutes after the agent's turn ends. When verifying an install, start a session in the environment `default` rather than the quickstart's `compose-sandbox`, match the agent's `hostname` output against `kubectl -n cma get pods`, and rerun `hostname` if the pod is gone.

## What you set

| Setting | Value | Caveat |
| --- | --- | --- |
| `egress.clusterCIDRs` | The cluster's API endpoint, such as `203.0.113.10/32` | Add pod, service or node ranges outside the four blocked ones |
| `image.pullPolicy` | `IfNotPresent`, to use images already on nodes | Never reuse a tag, or nodes keep the old image |
| Body limit on the TLS load balancer or ingress | 32 MiB | The Files API needs higher upload limits |
| Default read timeout there | 2 minutes | Git requests differ |
| Git read timeout | 10 minutes | For paths matching `^/cma-[a-z]+/git/` |